**Pasting a long list of URLs into a Cowork task: one approval per link?**

*Manual mode, about 60 URLs to summarize. Will I be approving 60 prompts?*

No. In **Manual** mode of a Cowork task that runs on your computer, Claude fetches without asking the links you type or paste, provided they are in the message box when you send your message. The limit is 100 links in each message, so 60 fit in one.

Claude does ask in two nearby cases: when an app or a web address put the text in the message box, even if you edited it, and when a link is only in a failed message that you send again with **Retry**. This is how the latest version of Claude Desktop behaves, and earlier versions and cloud tasks can differ.